# Decision guide: controlling Claude Code in a team's dev container

A dev container runs the same image and configuration on every engineer's machine, which makes it a practical point for applying organization policy to Claude Code. Two choices shape the setup.

## How should managed settings be delivered?

Managed settings are organization policy for Claude Code. On Linux, the file `/etc/claude-code/managed-settings.json` is applied at the highest precedence in the settings hierarchy.

**Copy the file from the Dockerfile** when it is acceptable for repository contributors to control it:

```dockerfile
RUN mkdir -p /etc/claude-code
COPY managed-settings.json /etc/claude-code/managed-settings.json
```

The limitation is that the Dockerfile lives in the repository. Any person with write access can alter this step or remove it.

**Use server-managed settings** when the policy should stay out of the repository.

## Where should outbound traffic be limited?

The container's outbound traffic can be narrowed to only the domains Claude Code needs. Those are the domains for inference and authentication; telemetry and error reporting connections are optional, and you can disable them.

**Run a firewall inside the container** by following the reference dev container in the `anthropics/claude-code` repository. Its `init-firewall.sh` script limits outbound traffic to the destinations that the script allows. This option requires extra permissions, which the reference supplies by adding the `NET_ADMIN` and `NET_RAW` capabilities through `runArgs`.

**Rely on your own network controls** if you prefer not to grant those capabilities. Claude Code works without the firewall script and without `NET_ADMIN` and `NET_RAW`, so all of them can be left out.